**Fast mode speed on Claude Fable 5.2**

Fast mode for Claude Fable 5.2 speeds up the model's output by as much as 2.5 times. The figure is an upper limit, which Anthropic also phrased as "up to 2.5 times the output speed" when it announced the feature on November 9, 2026. Anthropic presents Fast mode as the choice for users who want Claude Fable 5.2 performance and more speed.